**Can a hook script or Bash command find out what effort level Claude Code is running at?**

Read `CLAUDE_EFFORT`. Claude Code sets it automatically in Bash tool subprocesses and hook commands, so you don't define it yourself. It holds the effort level setting at the moment the subprocess starts: `low`, `medium`, `high`, `xhigh`, or `max`. The value matches the `effort.level` field passed to hooks.

The variable is only set when the current model supports the effort parameter, so a script should handle its absence:

```bash
if [ -n "$CLAUDE_EFFORT" ]; then
  echo "Effort level: $CLAUDE_EFFORT"
else
  echo "No effort level set"
fi
```